**Hosted on Azure** is the default hosting option for Claude Sonnet 5.6 on Microsoft Foundry, and it has two limits: some features aren't supported on it, and not every Azure subscription can use it. The hosting option is chosen while deploying the model with **Custom settings**, and that choice determines where prompts are processed. On Microsoft Foundry, the model ID for Claude Sonnet 5.6 is `claude-sonnet-5-6`.